**We run lots of Research in claude.ai. If everyone tags their chats before starting a run, will the whole Research cost show up under the tag?**

No. In the Usage and Cost Analytics API (beta header `analytics-usage-cost-2026-08-24`), a report grouped by a chat and session tag shows part of each claude.ai Research run's cost in a row where the `tags.claude_apps` value is `null`. That happens for every run, and it happens even when the chat has a tag, so tagging first doesn't change it. Rows with no value are expected in these reports. When you estimate Research spend for a tag value, remember that a share of it sits in the `null` rows and not under that value.